**Q: What's the exact `type` string for multi-agent coordination in Claude Managed Agents? I tried guessing plain "multiagent".**

The type carries a date suffix: `multiagent_20261001`. In Claude Managed Agents (beta), you set `multiagent` on the agent to coordinate several agents, subagents or threads:

```
multiagent: {
  type: "multiagent_20261001",
  subagents: {...},
  workflows: {type: "enabled"}
}
```

Here `{...}` stands for your subagent configuration. Pair the setting with a line in the system prompt that says when to start a run. Your client should also expect two things in such a setup. The work takes place in session threads, and tool confirmations are cross-posted, so any code that approves tool use has to handle those as well.